Most birdwatchers who come across a sightings journal's connector in Claude have never heard of the journal before, so they have no account to connect. The developer wants these newcomers to join at the moment they add the connector.

Signing in with Claude, a prerelease Beta Service, covers this case. A person who adds an eligible connector from the Connectors Directory or from a chat suggestion sees a dialog box in Claude with two choices. **Continue with Claude** lets a new user sign up for the journal while adding the connector. **Use a different login** is the other route. The flow begins with whichever one the person picks. The developer builds the server side: an OAuth app in the Claude Console and an authorization server that responds to the request Claude sends. Endpoints, parameters and behavior can change during the beta.